**Every new cloud session spends ages downloading my Docker images. Can I avoid that?**

*Our compose file pulls some huge images, and waiting on them in each Claude Code cloud session is painful. Ideally the containers would already be up when I arrive.*

You can skip the repeated download, but not the startup. Add `docker compose pull` or `docker compose build` to the cloud environment's setup script, the Bash script that runs before Claude Code launches. The environment cache keeps the pulled images, so each new session finds them on disk. Setup must finish within roughly five minutes for the environment to be cached.

The cache stores files only, not running processes. Containers therefore aren't up when a session begins, and Claude still starts them each session, for example with `docker compose up`.